Picture a command-line tool that starts a Claude login and then sits waiting for the outcome. Letting that login finish on some other machine opens a gap through which another person can be signed in as the tool's user. Sign in with Claude, in beta on Claude Platform, addresses this with a requirement for any app that awaits the result, including desktop and mobile apps: complete the sign-in on the device running the app.